**Why behavior can shift while the gateway configuration stays the same**

An administrator may see Claude Code act differently across the organization although the configuration of its LLM gateway, the service that relays developers' requests to a model provider, is untouched. One possible cause sits on the developer machines. Part of what Claude Code does ships inside the installed version and is not configured at the gateway. When developers move from one release to the next, that part moves with them, so the installed Claude Code version is a source of change on its own.